Cross-border VAT (value-added tax) compliance, automated with a Claude Code agent, is the last of three subjects in the description of a talk about a murder mystery game business. The wording used there is "Cross-border VAT compliance automated with Claude Code agent." That talk is a Code with Claude London session, identified in its claude.com address as "From idea to income: how I built an AI-powered murder mystery game business with Claude."